**Every branch prepares differently**

A regional manager at a credit union notices that hiring meetings vary by branch. Some managers arrive with notes, others arrive cold, and the first part of each meeting goes to reading feedback aloud. She has already tuned her own setup in Claude Cowork.

Her customized `/recruiting-pipeline` skill, which began as part of the Human Resources plugin for Claude Cowork, can be shared with teammates. It now carries her rubric, her convergence threshold for panel agreement, and the rule that the hiring decision stays with humans. Once she shares it, every hiring manager and recruiter walks into the debrief with the same brief, the summary of where interviewers agreed and split. The panel then spends its time on the open questions instead of re-reading scorecards.